**Q: Quick one: is `VIDEO_SDK_BASE_URL` mandatory for a Zoom Video SDK app?**

It is optional. The Video SDK environment variable reference in the Zoom plugin for Claude (Anthropic's knowledge-work-plugins repository) marks `VIDEO_SDK_BASE_URL` as Optional, the only key in its table with that label. The variable gives the base URL for your app backend, and you set it to your deployed environment. Keep it separate from `VIDEO_SDK_TOKEN_ENDPOINT`, which is also a URL tied to your backend but is required: that one is the specific address clients call to fetch a short-lived Video SDK token.